**The address in the Cowork web fetch prompt**

The web fetch prompt, shown in a Cowork task on your computer before Claude fetches certain links, displays the address in full. Check it before you answer, because an address can carry information from your task to the site. A site can also redirect Claude to another site, and Claude doesn't ask again when that happens. This describes the latest version of Claude Desktop. Earlier versions and cloud tasks can differ, and not every account has the prompt.